Document first, question second: that is the layout of a cited-answer request to the Claude API in C#. Both blocks sit in one user message. The question is a `TextBlockParam`, and the material to cite is a `DocumentBlockParam` with a `Title`, citations enabled, and a `PlainTextSource` wrapping the text.

```csharp
var response = await client.Messages.Create(new MessageCreateParams
{
    Model = "claude-opus-5-6",
    MaxTokens = 1024,
    Messages =
    [
        new UserMessageParam
        {
            Content = new List<ContentBlockParam>
            {
                new DocumentBlockParam
                {
                    Source = new PlainTextSource("The library opens at nine. It closes at six."),
                    Title = "Opening Hours",
                    Citations = new CitationsConfigParam { Enabled = true },
                },
                new TextBlockParam { Text = "When does the library close?" },
            },
        },
    ],
});
```